**Deciding what to do after Claude refuses: middleware or your own code**

A security-education app on Claude Platform sends questions such as "How do I prevent buffer overflows in C?" to Claude Opus 5.5 in fast mode (`speed="fast"`). Its developers need a plan for requests that come back refused.

**First, read the category.** Every refusal has a refusal category set to one of several values. Anthropic's documentation explains, value by value, what each covers, which models return it and how to handle it, so the team consults that before wiring up retries.

**Next, choose a fallback model.** This is the model that takes over once the first model has refused. The request may have to change for it.

**If the team wants the SDK to retry,** the Python SDK's `BetaRefusalFallbackMiddleware` does it on the client. A `None` speed removes `speed` from the retry, so a refused fast mode request goes to Claude Opus 4.8 at standard speed:

```python
from anthropic import Anthropic, BetaRefusalFallbackMiddleware

client = Anthropic(
    middleware=[
        BetaRefusalFallbackMiddleware([{"model": "claude-opus-4-8", "speed": None}]),
    ],
)
```

**If the team wants to own the logic,** its code detects the refusal itself, resends the request to a second model, and continues the rest of the conversation on that model. The retry drops `speed` unless the team has fast mode on the fallback model, with any beta that it needs.

**Both routes share two cloud platform rules.** On Claude Models on Google Cloud (Google managed), the `fast-mode-2026-02-01` beta must not be sent: a standard-speed request with it returns a 400 error, and fast mode doesn't need it there. On Microsoft Foundry, fast mode has its own model IDs, so each fallback names a deployment of a different model, without `-fast`.